`docker compose run` starts the setup component of a Claude Enterprise MCP tunnel on Docker Compose. Run it from the deployment directory and paste the setup token at the prompt:

```bash
(
  printf 'Setup token: '; read -rs API_TOKEN; echo
  export API_TOKEN
  docker compose run --rm -T -e API_TOKEN setup </dev/null
)
```

Setup writes its certificate authority (CA) and the proxy's server certificate to `data/`, and it keeps a CA that it finds there. The log ends with `init completed successfully`.